**I turned on top-level automatic caching for my multi-turn Claude API agent. Does that make explicit breakpoints unnecessary?**

Keep one. The recommended setup for a multi-turn agent pairs the two mechanisms, each covering a different part of the prompt:

1. A single explicit breakpoint, a cache marker that you position yourself, goes on the static system prefix, the part that is identical on every turn.
2. Top-level automatic caching handles the conversation tail, the messages that accumulate as the agent works.

The second half applies only where automatic caching is available, so confirm that it is before depending on it. Either way, the setup assumes a stable prefix: editing the system prompt, switching models, or adding and removing tools mid-session still invalidates the cache.